# Configuration Keys for a Zoom REST API Integration

Anthropic's knowledge-work-plugins repository on GitHub contains a Zoom plugin under `partner-built/zoom-plugin`, a Claude plugin for planning, building and debugging Zoom integrations. One of its skills, `rest-api`, carries a reference file, `references/environment-variables.md`, that names the environment variables an integration with the Zoom REST API uses. The file divides them into two groups.

The first group holds the standard keys of a `.env` file, the file in which a project keeps its environment variables. There are five of them: `ZOOM_CLIENT_ID`, `ZOOM_CLIENT_SECRET`, `ZOOM_ACCOUNT_ID`, `ZOOM_REDIRECT_URI` and `ZOOM_WEBHOOK_SECRET`. For each key, the reference records whether it is required, what it is used for and where in Zoom Marketplace the value can be found.

Only two of the five are marked as required without any condition. `ZOOM_CLIENT_ID` gives the OAuth app its identity for API access, and `ZOOM_CLIENT_SECRET` is that app's secret. A developer finds both values in the same place, by going to Zoom Marketplace, then the OAuth app, then App Credentials. The other three keys are conditional, each tied to an OAuth mode or to whether the integration receives events.

The second group is smaller and is headed "Runtime-only values". It contains `ZOOM_ACCESS_TOKEN` and `ZOOM_REFRESH_TOKEN`. The reference keeps these two tokens apart from the table of standard `.env` keys and lists no Zoom Marketplace location for them. Counting both groups, the file names seven variables: five standard keys and two values that belong to runtime.